**Q: After tearing down and rebuilding the road trip planner, my chat came back as an empty trip. I've also seen the stop button return 403. Are these bugs?**

Both come from how the app tracks sessions. The road trip planner quickstart keeps a Claude Managed Agents session ID in a browser cookie. A 403 from the stream, the chat, or the stop button means the cookie names a session that this app's planner did not create, or one that was archived. Reload the page and `/api/session` issues a fresh session. The empty trip after a teardown is expected: the cookie pointed at an archived session, archived sessions cannot take another message, and so a new one was created.